**Why the border stays thin on an enlarged Claude button**

After a developer raises the font size of a Claude Platform OAuth (beta) sign-in or Linked billing button, the border is still 1 pixel wide and the focus outline is no thicker than before. This is the specified behavior. All other sizes, such as the logo and the minimum height, are tied to the font size. The border and the focus outline are the only two parts of the Claude button that don't scale.

```css
min-height: calc(40em / 14);                    /* follows font-size */
border: 1px solid var(--claude-button-border);  /* stays 1 pixel */
```